`slack_grid_channel` is a settings level found under `sources.enabled` and `sources.environment_id` in the `anthropic_beta_claude_tag_slack_channel` data source, which the public beta Anthropic Terraform provider offers for Claude Tag channels. It carries a nested, read-only `slack` block with Slack's own identifiers for the channel under another workspace. In `sources.enabled.slack_grid_channel.slack`, those are `channel_id`, starting with `C` or `G`, and `workspace_id`, starting with `T`.

```text
sources.enabled.slack_grid_channel.slack.channel_id
sources.enabled.slack_grid_channel.slack.workspace_id
```